# Decision guide: keeping designs and decks when you change computers

This guide covers Design and Slides, a beta feature of Claude Desktop in Claude for Government in which Claude makes designs (mockups, posters, web pages) and slide decks. It needs Claude Desktop 6.6395.0 or later, and administrators must have turned it on.

**Will the work move with my data?** No. Designs and decks are kept on the computer where you made them and are available only there. The zip file that moves your data to another computer leaves them out. Export anything you want to keep before you move.

**Where do I find what I have?** Click **Artifacts** in the sidebar, then click a design or deck to open it. With Cowork, the page also lists your other artifacts, which are the interactive pages that Claude builds for you.

**Which export format is available?**

| Item | Web page (HTML) | PDF | PowerPoint file |
|---|---|---|---|
| Design | Yes | Yes | No |
| Deck | Yes | Yes | Yes |

If a colleague needs a PowerPoint file, only a deck can supply it. For a poster made as a design, choose between HTML and PDF.

**How do I start the export?** Open the item and click **Export**. Versions of Claude Desktop earlier than 19.9903.0 add a step, which is clicking the item's title first.

**What if I use only a keyboard?** Exporting, like editing a design or deck yourself, requires a mouse or another pointing device, so have one ready for the move. The keyboard alone is enough for asking Claude to create a design or deck and to change it.